Some Claude apps cannot be called repeatedly in a test without writing to a production database, sending email or triggering an external side effect. An eval of such an app still has to exercise its retry logic, tool wiring and context assembly. The answer is to replace only the production-touching dependencies with mocks and leave the remaining code untouched, doing so in a small layer around the entry point. That layer is the thin test-mode wrapper, which the claude-api skill's build-eval workflow calls the stubbing fallback.